**`platform-efs-attestation-2026-11-05` in the Anthropic Go SDK**

`platform-efs-attestation-2026-11-05` is the beta value tied to `policy_attestations` on beta user profiles. As of version 2.19.0 of the Anthropic Go SDK (2026-12-07), a caller had to pass it to read or write that field. Each value in `policy_attestations` was an object, or null to withdraw it. The eligibility list methods were an exception to the manual step, because they sent this beta value themselves.